**I thought Inference hooks scan everything, including Claude's final answer. In a Cowork request that uses the O365 connector, which steps get checked?**

Up to three steps are checked, and the final answer isn't among them. Suppose a user in a Claude Enterprise organization asks Cowork, "Find my calendar for tomorrow":

1. The prompt is checked as it arrives.
2. Claude's tool call to the O365 MCP connector is checked, but only with **Validate tool calls** on.
3. The tool result coming back with the meetings is checked.

At each hooked point, the flow waits until your AI security server, the HTTPS service issuing allow or deny verdicts, has answered. The fourth step, Claude's response back to the application with tomorrow's schedule, is not hooked today.